To show a price preview before each job, a cricket match-recap generator divides character count by a fixed number and calls the result tokens, the units that Claude bills in. The divisor was measured on Claude Sonnet 4.6. On Claude Opus 4.8 the preview keeps coming in low.

The two models split text differently. Claude 4.7 and later models, plus Claude Mythos Preview, use a newer tokenizer that yields approximately 30% more tokens from identical text. Claude Sonnet 4.6 and earlier models use the previous tokenizer. The newer one contributes to the improved performance of those models on a wide range of tasks.

A flat 1.3 correction is only a rough start, because the exact increase depends on the content and the shape of the workload. The developer should remeasure the divisor on real match reports run through Claude Opus 4.8.